**Delete File endpoint (Claude API)**

Delete File is the Claude API endpoint that deletes a file. A client calls it by sending an HTTP request with the `DELETE` method to the path `/v1/files/{file_id}`, where `{file_id}` stands for the ID of the file being removed. On the direct API, the path is appended to `https://api.anthropic.com`.

```
DELETE /v1/files/{file_id}
```

The response is a `DeletedFile` object that reports the ID of the file that was deleted.